**Contacts tag, Zoom Team Chat API**

Contacts is a tag (operation group) of three GET operations in the Zoom Team Chat API. Two work on the user's own contacts under `/chat/users/me/contacts`: one lists them and one gets a contact's details by identifier. The third searches company contacts at `/contacts`. The Zoom plugin in anthropics/knowledge-work-plugins lists them in its `team-chat.md` reference.

```
GET /chat/users/me/contacts               getUserContacts
GET /chat/users/me/contacts/{identifier}  getUserContact
GET /contacts                             searchCompanyContacts
```